**Silent drift between an eval script and production**

Nothing alerts a developer when a Claude call copied into an eval script stops matching what production does. The scores keep arriving, but they describe the copy, so the eval measures the wrong thing. The remedy is to leave the call where it lives and have the runner invoke the application's actual entry point for every input. Writing a second version inside the script is the failure mode called reimplementing the app.